**Decision guide: does the cloud route matter for Claude's memory tool?**

The memory tool gives Claude a directory of files that it reads and writes across conversations, with the developer's application carrying out each file operation. Teams that already run Claude through a cloud provider often ask whether adopting it forces a change of platform. It does not, provided the platform is one of the seven supported ones. The cases below cover them all.

*The workload runs on AWS.* Three routes offer the memory tool: Amazon Bedrock, Amazon Bedrock (bedrock-runtime), and Claude Platform on AWS. Each is listed as Available for all models, so memory support gives no reason to prefer one AWS route over the other two.

*The workload runs on Google Cloud.* Claude Models on Google Cloud comes in two offerings, Anthropic managed and Google managed. Both support the memory tool with all models, and the choice between them can rest on other criteria.

*The workload runs on Microsoft Foundry.* The memory tool is supported there under the same terms.

*The workload calls Anthropic directly.* The Claude API supports it too.

Counting those up gives three AWS routes, two Google Cloud offerings, Microsoft Foundry and the Claude API, which makes seven. On every one, the API that carries the feature is the Messages API.

A second question usually follows: must the team move to a particular model? The support entry reads "All models," so memory places no such requirement. A project on `claude-opus-4-8` and a project on `claude-sonnet-5-6` can both use the tool. The real design work lies in the handler that executes Claude's file requests and in the storage behind it.